Late on a Thursday, a letter threatening a lawsuit reaches litigation support specialist Emeka, and the lawyers need context fast. Of the three modes in the `/brief` skill, part of the legal plugin in Anthropic's anthropics/knowledge-work-plugins repository, the incident brief is the one built for this moment:

```
/brief incident [topic]
```

Emeka replaces `[topic]` with a description of the threat. The incident brief is a rapid briefing for developing situations that require immediate legal attention, such as data breaches, litigation threats, regulatory inquiries and IP disputes. It differs from `/brief daily`, a morning summary, and from `/brief topic [query]`, which researches a specific legal question. Like every briefing from the skill, it is not legal advice and should be reviewed by qualified legal professionals before being relied upon.